When a flagged-message read fails on Claude Platform on AWS or Claude Models on Google Cloud (Anthropic managed), check the request headers. On these platforms the Safety Cases API (beta), which returns the messages that Anthropic flagged in a Safety Case, doesn't let you read messages sent with a user profile. It also rejects any read that carries a user profile header, so `anthropic-user-profile-id` must be absent from all message reads.